An engineering director archived what looked like an unused workspace in the Console. Now her team sees "Claude Code has been disabled for your organization", and she wants everyone working again with the same spending caps as before.

She had archived the Claude Code workspace, and recovery takes three steps:

1. An admin contacts Anthropic support at support.claude.com to turn Claude Code back on.
2. Once support has done so, the user signs in again with the option that creates an API key.
3. An admin sets spend limits and other workspace settings again.

The third step is needed because the old configuration doesn't come back. The first sign-in that creates a key also creates a new Claude Code workspace, and that workspace has none of the old spend limits and settings.